**How to prepare a floor plan for the Claude for Manufacturing floor view**

The daily-production-report skill in the Claude for Manufacturing plugin builds its floor view, a schematic of the plant with machine figures in place, from a drawing that the user supplies. These steps match the way the skill reads that drawing.

1. **Export to PDF or an image.** A DWG or other CAD file cannot be read directly. The skill has Claude say so and ask for a PDF or image export.

2. **Send one floor per drawing.** For a plan with several floors or a mezzanine, Claude is told to ask for one floor at a time and set up the main floor first. Other floors are not supported yet.

3. **Check that machines carry labels.** The skill treats machines as labelled shapes. Walls, dimension lines, utilities, doors, columns, aisle names and notes are ignored. A box without a label is counted and asked about, never assumed to be a machine.

4. **Include the key if machines are coded.** With codes such as `M-04`, the key is read before the machines. The label stays verbatim, the key supplies the name used to propose the asset, and the proposal says the name came from the key.

5. **Make the text legible.** Each label receives a read mark, `clear` or `unsure`. Small, rotated, overlapped, cut-off or low-contrast labels are `unsure`, and no asset is ever proposed from one. Claude quotes what it read with a question mark and asks for a correction.

The marks determine the drawing's `read_confidence`. It is `clean` when all labels are `clear` and `partial` when some are `unsure`, in which case those are listed. It is `poor` when more than a quarter of the machines are `unsure` or the text is unreadable at normal size, and Claude then stops and asks for a clearer plan or a larger export. The quarter is a starting cutoff, not a plant-set value.